`ListBatchInferences`, spelled in the plural, is the IAM action on Claude Platform on AWS for `GET /v1/messages/batches`. Three singular actions handle one existing message batch. `CancelBatchInference` authorizes `POST /v1/messages/batches/{id}/cancel`, and `DeleteBatchInference` authorizes `DELETE /v1/messages/batches/{id}`. `GetBatchInference` does double duty: it permits reading the batch's metadata and downloading its results from `GET /v1/messages/batches/{id}/results`.